**Major: An Enterprise App-Building Platform Powered by Claude**

Major is a partner product listed on the Claude Marketplace at claude.com, where it appears under the label "Enterprise App Building | Powered by Claude." Its listing summarizes the product in one line: "Build dashboards, automate workflows, and run agents on your company's data, governed by IT."

The listing describes Major as a governed platform. "Governed" here refers to a division of roles. Anyone at a company can build, ship, and run internal apps, workflows, and AI agents, while the IT department stays in control. The teams named as users are operations, finance, and go-to-market, and they use Major to build their own tools.

Claude has two jobs inside the product. It powers Major's builder, and it also powers Major's agents. In doing so it works with the company's data, its documents, and the systems the company already uses.

IT's control rests on three mechanisms that the listing names:

1. **Role-based access**, in which access depends on a person's role.
2. **Per-tool permissions**, in which permissions are set tool by tool.
3. **SSO/SCIM**, meaning single sign-on and System for Cross-domain Identity Management, a standard for provisioning user accounts.

According to the listing, these give IT control over two things: what gets built on Major and who uses it. A finance team can therefore build a tool for itself on Major, with Claude powering the builder, while IT retains control over that tool and its users.